Extended thinking is deprecated, yet on two older models it is still a condition for reasoning between tool calls. On Microsoft Foundry (hosted on Anthropic) and on Claude Models on Google Cloud (Google managed), a Messages API request to Claude Haiku 4.5 or Claude Opus 4.5 interleaves only if it uses extended thinking and the beta together. Either one alone is not enough. For that pair of models on those platforms, the feature, interleaved thinking, is in beta.